# Briefing: Framework Choice and Handoff in `build-mcp-server`

**Subject.** Phases 4 and 5 of `build-mcp-server`, the skill in the mcp-server-dev plugin that guides Claude through helping a developer build a Model Context Protocol (MCP) server.

**Recommended frameworks.** Other frameworks exist, but the skill names two as having the best MCP-spec coverage and Claude compatibility.

- The official TypeScript SDK, `@modelcontextprotocol/sdk`, is the default. The skill credits it with the best spec coverage and says it is first to get new features.
- FastMCP 3.x, published on PyPI as `fastmcp`, is for users who prefer Python or are wrapping a Python library. It is decorator-based with very low boilerplate.

**A naming hazard.** The recommended FastMCP is jlowin's package. It is not the frozen FastMCP 1.0 bundled in the official `mcp` SDK.

**Override.** A user who already has a language or stack in mind should get it, since both frameworks produce identical wire protocol.

**What follows.** Framework is one of four decisions, along with deployment model, tool pattern and auth. Once all four are settled, Claude is told to do exactly one of the following:

1. For remote HTTP with no UI, scaffold inline, using `references/remote-http-scaffold.md` for portability or `references/deploy-cloudflare-workers.md` for the fastest deploy.
2. For an MCP app (a server with interactive in-chat widgets), summarize the decisions and load `build-mcp-app`.
3. For MCPB (a local server bundled with its runtime), summarize the decisions and load `build-mcpb`.
4. For a local stdio prototype, scaffold inline and flag the MCPB upgrade path.

**Handoff rule.** When passing work to another skill, Claude restates the design brief in one paragraph so that the next skill does not ask the same questions again.